**Q: I'm new to Claude Code and keep seeing "server-side classifier review" mentioned with auto mode. What does that actually mean?**

In auto mode, a classifier model reviews Claude's actions before they run and blocks the ones it judges risky, so you get fewer permission prompts. Claude Code has two ways to get that review. It can send its own classifier requests, or it can ask the server to do the checking.

Server-side classifier review is the second way. Claude Code asks the server to check the actions that are sent for review as part of the session's model requests, in place of sending classifier requests of its own. Where the server reviews the actions, the server's verdicts decide them. Whether a session asks depends on its connection type and Claude Code version.